**Q: Angry message from a designer: we signed her out of our company's Claude org and she got kicked from her personal plan too. Bug?**

That's how it works. With the Claude Enterprise Admin API sign-out (`POST /v1/organizations/users/{user_id}/sign_out`, beta), OAuth tokens are the only item scoped to the organization making the request. The rest is attached to her Claude account:

- sign-in sessions
- trusted devices
- push-notification registrations

Because those belong to the account, ending them also affects any other organization she's in and any individual plan she has. She keeps her seat and role in your organization and can sign in again right away, though she'll need to register her trusted devices again.